**Q: Our indication is crowded. I assume the asset-comps competitive map cuts the smaller competitors once it hits its word limit?**

No. In the anthropics/life-sciences repository, the asset-comps synthesis phase gives about 3,500 words as a guide, not counting the Sources section, and it tells Claude not to drop a competitor or a cited figure to get under that number. Three savings are allowed instead. Paragraphs don't repeat what a table already shows. Programs at Levels 3 and 4, out of the workflow's four competitor levels, and minor standard-of-care drugs stay at their one bullet or table row. Background that the reader already knows is left out.